**Q: Before I tell my team to switch, can I count on Claude's memory import carrying over every entry from our current AI service?**

No. Memory imports into Claude are experimental and still in active development, and at this stage Claude may not always successfully incorporate imported memories. The warning applies to both the new and legacy memory experiences. Imports are available on Free, Pro, Max, Ultra, Team and Enterprise plans, on the web and Claude Desktop.

After importing, have each person check the result: new-experience users review entries in the memory panel, and legacy users click "Manage edits." If your current service supports generating files, asking it for a Markdown export gives each person a copy for their records.